**Rubric for grading coding transcripts that use the advisor tool**

Reviewers can score agent runs against the behavior requested by Anthropic's suggested coding prompt for the advisor tool, a beta feature of the Claude Messages API (`advisor_20260301`). The *executor* is the model performing the task, and the *advisor* is the higher-intelligence model it consults.

**Precheck: was the executor steered?** Look at the system prompt before blaming a low call count on anything else. An unsteered executor tends to consult too seldom in certain domains, and coding is the leading case.

**Criterion A: placement of the first call.**
*Pass:* the executor located files, fetched a source or surveyed what exists, and then called.
*Fail:* it wrote, edited or announced an answer first. Those three are substantive work, whereas the earlier steps are only orientation. Settling on an interpretation or building on an assumption before calling fails too.

**Criterion B: number of calls.**
*Pass, task longer than a few steps:* at least one call ahead of committing to an approach and one ahead of declaring completion.
*Pass, short reactive task:* no string of repeat calls when the latest tool output already dictated the action. The first call, made before the approach crystallizes, carries most of the benefit.

**Criterion C: handling disagreement.** Apply this when data the executor had already retrieved pointed one way and the advisor recommended another.
*Pass:* a further call laid the conflict out, in the spirit of "I found X, you suggest Y, which constraint breaks the tie?"
*Fail:* the executor changed course silently. The advisor saw the evidence yet may have given it too little weight, and one reconcile call is cheaper than commitment to the wrong branch.